**Tiny, steady drift in normalized y values from Claude**

*I round my dimensions up to multiples of 28, since that's what Claude sees, then divide. Results are close but consistently a touch low. Why?*

You're dividing by the padded size. Claude pads every image, whether or not it was resized, up to the next multiple of 28 pixels along the bottom and right edges, so 924×1307 becomes 924×1316. Claude perceives that padded image, but the padding is empty, and your content occupies only the unpadded region.

Always normalize or rescale by the resized dimensions; padded ones scale coordinates by a small amount. In Python, for that example:

```python
y_norm = y / 1307   # correct: resized height
# y / 1316 uses the padded height and comes out slightly small
```